**Worked example: mapping a research session to Revolut X plugin tools**

Suppose a trader uses the Revolut X plugin, made by Revolut LTD. and found in the Claude marketplace, to research a trading idea. The plugin lets people check balances, view orders, analyze markets and backtest trading strategies on Revolut X through natural language in Claude. The steps below pair the trader's plain-language requests with the listed tools whose names match them.

*Reading up first.* The trader writes, "Show me what articles are available, then search them for my topic." The plugin has two knowledge base tools that fit this kind of request: `list_kb_articles` and `search_kb`.

*Finding a market.* Next comes, "Which currencies and pairs can I look at?" Among the plugin's market data tools, `get_currencies` and `get_currency_pairs` carry those names.

*Studying that market.* The trader then asks about the order book, tickers, candles and public trades for one pair. The four remaining market data tools correspond by name: `get_order_book`, `get_tickers`, `get_candles` and `get_public_trades`. Together with the two above, they make six market data tools in all.

*Testing the idea.* Finally the trader says, "Backtest this strategy." To backtest is to run a strategy against past market data. The Revolut X plugin includes two tools with the `grid_` prefix, `grid_backtest` and `grid_optimize`.

Across the session the trader's requests relate to ten of the plugin's tools: two for the knowledge base, six for market data and two for strategy testing.